**Q: Product wants a number: how much does it hurt when our Claude Haiku 5.5 chats lose earlier reasoning? Is counting drops enough?**

A drop count shows that reasoning was lost, not what the loss cost. Claude Haiku 5.5 has preserved thinking, so editing an earlier turn invalidates the thinking blocks after it. To price that, run your Claude API harness unchanged through your eval with `drop_block` set in the eval runner's configuration, so invalid blocks get dropped rather than causing errors. Save `input_transformations`, where dropped blocks are reported, from every response. Then join those records to each conversation's eval score and token usage. The joined data shows whether conversations that lost thinking scored worse or spent more tokens, and how large the gap is.